Every night, an agent that Fatima wrote with the Claude Agent SDK regenerates data-cleaning scripts for her research lab. She wants to confirm that the output is usable as soon as the agent is done, and to store some state about the session for the next day. Her current fix is a second scheduled job that starts an hour later and assumes the first one has ended.

The `Stop` hook removes the guesswork about timing. Hooks are callbacks that the Agent SDK fires at particular points in the agent loop, and `Stop` fires when the agent finishes. Its common uses match what Fatima needs: validating the result and saving session state. She can put both steps in a `Stop` callback, which runs in her application process. The event is supported by both the Python and TypeScript SDKs.